**One feature, four homes: how memory stores vary across platforms**

A Claude Managed Agents session begins with a fresh context by default, and the state that the agent builds up is gone when the session ends. Memory stores are the remedy: they hold user preferences, project conventions, prior mistakes and domain context so that a later session can draw on them.

Some properties are constant wherever the feature is offered. It is always delivered through the Managed Agents API, and it is always in beta; no model has memory stores at a later status. The supported platforms number four: the Claude API, Amazon Bedrock, Claude Platform on AWS, and Claude Models on Google Cloud (Anthropic managed).

Other properties change with the platform, and the two AWS-related offerings illustrate two separate kinds of change.

The first kind concerns how a store is reached. On Amazon Bedrock the agent does not see a directory mounted in its sandbox. It works with the store through memory tools that the service runs. Bedrock also has its own beta header for memory store requests, `managed-agents-2026-04-01`, where the other three platforms use `agent-memory-2026-07-22`.

The second kind concerns which sessions may use a store at all. Claude Platform on AWS offers memory stores for all models, yet a session on a self-hosted environment can't attach one there. A team that plans to run its sessions on self-hosted environments on that platform has to design without memory stores for those sessions, whichever model it picks.

Portable code therefore treats the header, the access path and the environment type as per-platform settings.